**Q: Is there anything missing from a variant manifest that `trade-study-report` refuses to work around?**

One thing: `source_ref`, the required field recording where a row's values came from. In the missing-behavior table of the claude-for-manufacturing variant manifest contract, an absent `source_ref` is the only situation that blocks, while gaps such as absent analysis results or absent properties only degrade the report. The `trade-study-report` skill blocks that row, because every score must cite its source and an unsourced property cannot be scored. A row in the contract's worked example carries the field like this:

```yaml
source_ref: "design-space-explore/2026-09-08/TS-2026-014"
```